Recipes from a cooking app's Claude API feature used to run long, so the developer tightened the output limit and the screen now seems to fill sooner. Is that enough to announce an improvement?

Under the ground rules of `/claude-api latency-optimize`, the claude-api skill's latency workflow, it is not yet a win. Two pieces of evidence are required, both from this app's own workload. The project's eval, its check of answer quality, has to show that quality held. A measurement has to show that the wait fell. Limits get no exemption, and neither do caching or streaming, because every workload differs. The developer therefore runs the recipe eval with the new limit and times the old and new setups side by side before claiming anything.